An incident-analysis agent on the Claude API does heavy investigation early and routine write-up later. Its developer wants to move to another model, or lower the top-level `effort`, for the write-up phase, but either change throws away the cached history. Prompt caches are per-model, and a top-level `effort` change should be treated as starting the cache over.

The cheapest moment for such a change is a point where the prompt cache is already going to break. There are two. One is the first request after a compaction, the step that condenses a long conversation. The change belongs on that following request and should stay off the request that triggers the compaction. The other is between conversations. For this agent, that means holding the model and effort steady until a compaction has happened, then switching on the next request, or starting the write-up as a new conversation.